Positive formatting instructions tell Claude what its output should look like instead of naming what to avoid, and they are a particularly effective way to steer the format of responses from current Claude models. A prohibition such as "Do not use markdown in your response" can be rewritten as a description of the target: "Your response should be composed of smoothly flowing prose paragraphs."